Sensor readings arrive continuously from a greenhouse operator's equipment, and the data engineer wants to process them as they flow in. He uses MongoDB Atlas and would like to set up and supervise this from Claude. The MongoDB Atlas plugin for Claude can build streaming pipelines: it creates, monitors and manages Atlas Stream Processing workspaces, connections and processors. Four tools in its marketplace listing carry the streams name:

```
atlas-streams-build
atlas-streams-discover
atlas-streams-manage
atlas-streams-teardown
```

With the plugin, the engineer can ask in natural language for a workspace, a connection and a processor to be created, and later ask Claude to monitor or manage those same Atlas Stream Processing resources.